Voice settings is the place to change Claude's speaking voice on the web and desktop. Claude offers several voice options when a user first starts voice mode, the beta feature for spoken conversations. To pick a different one later, go to Settings > General, scroll down to Voice settings, and select the preferred voice. Clicking an option plays a preview, and clicking it again stops the preview.